A memory version, with an ID beginning `memver_`, is an immutable snapshot of a memory in a Claude Managed Agents memory store. Memory stores are in public beta and hold small text files, called memories, that persist across sessions. Each mutation of a memory produces one such snapshot. Versions keep accumulating for the lifetime of their parent memory, and they provide an audit trail along with point-in-time rollback.